**Q: A reviewer said my Agent Skill's description is "only half done." It reads "Creates GitHub issues." What's the other half?**

It says what the Skill does but not when to use it, and an effective description covers both. It should also be specific and include key terms. The description is part of the metadata that is pre-loaded at startup, before Claude opens `SKILL.md`, so the usage conditions belong there.

```yaml
description: Creates GitHub issues from bug reports. Use when the user wants to file a bug or open an issue.
```

The first sentence states the function, the second states the occasion, and terms such as "GitHub," "bug" and "issue" make the subject concrete.